# From event to diagnosis: a small JavaScript helper for CMEK alerts

Suppose an operations tool needs to turn encryption key webhooks into follow-up work. These events belong to organization webhooks (beta, Claude API) and concern customer-managed encryption keys (CMEK), which the Admin API calls external keys. `external_key.failed` is sent when your key management service (KMS) keeps refusing Anthropic's use of a key, as happens after someone disables it or removes Anthropic's access. `external_key.recovered` is sent when, after that failure event, the key works again.

The two plain JavaScript functions below use no SDK:

```javascript
function validationPath(event) {
  const { type, id } = event.data;
  if (type !== "external_key.failed" && type !== "external_key.recovered") {
    return null;
  }
  return `/v1/organizations/external_keys/${id}/validate`;
}

function diagnose(cmekError) {
  switch (cmekError) {
    case "cmek_key_disabled":
    case "cmek_key_network_blocked":
      return "KMS refuses Anthropic";
    case "cmek_key_unreachable":
      return "Anthropic can't reach the KMS";
    default:
      return "not a CMEK key error";
  }
}
```

`validationPath` treats both event types alike, because each calls for the same response. Return `2xx` to the delivery first. Afterward, send a `POST` to the returned path, authenticated with an Admin API key or an `org:admin` token. The ID in the path comes from `data.id`, not from the top-level `id`, which starts with `whe_` and identifies the event.

`diagnose` labels the errors that a Messages API request can return in a workspace that uses the key. Two of them indicate a refusal, and the third indicates a failure to reach the KMS. An error can persist for a few minutes after a fix, so one seen immediately after a repair needs a retest before you conclude that the repair failed.